After a reorganization, an engineering manager finds that her direct reports have tripled, and she asks whether this is happening elsewhere. Jake Brereton, COO at LaunchNotes, described the pattern in Anthropic's case study of the company. "The macroeconomic environment has forced companies to tighten their belts, which has particularly impacted middle management in product engineering," he said. He added: "Many engineering managers who previously oversaw teams of five now manage fifteen, yet still need to deliver the same quality of leadership and results." The case study says this wider scope makes it hard to sustain team alignment, keep real-time project visibility, and address bottlenecks and anomalies proactively. LaunchNotes positions Graph, its developer productivity product built on Claude in Amazon Bedrock, to help such managers lead larger teams.